**Letting Claude send messages and fetch data in Slack**

Someone who wants Claude to send a Slack message, create a Slack canvas, or fetch data from Slack needs a connection between Claude and Slack. The Claude marketplace on claude.com carries a listing for that purpose, with an "Add to Claude" link. Sending messages, creating canvases and fetching Slack data are the three abilities named at the top of that listing, and the integration it presents is the Slack connector.